**Q: Can Claude pull Semrush or Ahrefs data with the Windsor.ai web analytics plugin?**

Yes. The seo-tools skill in the Windsor.ai for Web Analytics plugin reads SEO tool and webmaster data through Windsor.ai. From Semrush, Ahrefs, SE Ranking and Serpstat it reads rankings, keywords, backlinks and competitors. The same skill also reads search performance from Bing Webmaster Tools and data from PageSpeed Insights. Organic Google Search figures from Google Search Console are handled elsewhere in the plugin, by the google-search-console skill.